**Q: We run PingFederate rather than PingOne. What's the procedure for proving that SCIM and SSO disagree on the email for Claude?**

Run two separate traces and compare where they end. First, in the PingFederate Admin console, locate the SP Connection for Claude, open Attribute Contract Fulfillment, find the `email` attribute, and follow its source back to the IdP adapter or LDAP data store. Second, open the SCIM provisioning connector or outbound provisioning channel for Claude and trace the source of the email attribute it sends. Two traces that lead to different directory attributes confirm the mismatch. The procedure is relevant to Claude Enterprise plans and Console organizations using SCIM provisioning, where the provisioned and asserted emails must match exactly.